**Does a Claude Code cloud session end once the pull request exists?**

*My PR is up, but CI failed and a reviewer left notes. I'm guessing I need to start a brand-new session and explain everything again?*

No new session is needed. A Claude Code cloud session stays live after its pull request is created, and further edits happen in the same conversation. Copy the CI failure output or the reviewer's comments, paste them into the session's chat, and ask Claude to address them.

If you'd rather not relay that feedback by hand, Claude Code has a feature called Auto-fix pull requests, in which Claude monitors the PR automatically.